**Should `medium` be my baseline on Claude Fable 5.2?**

*Cost matters to us, so I figured I'd begin tuning Claude Fable 5.2 at `medium` effort and only go up if quality suffers. Sensible?*

The recommended starting point is `high`, which is also the default for Claude Fable 5.2 on the Claude API. State `effort` as `high` explicitly in your requests, run your evals there, and then run the same evals at `medium` and at `xhigh`.

Effort on Claude Fable 5.2 sets how much the model thinks, how many tool calls it makes, how long a turn takes, and how many tokens it uses. Results at all three levels show what changes when you move down or up. You may still end up choosing `medium`, and your own eval results should decide that.